While writing unit tests for a ferry company's timetable assistant, an engineer builds a fake Claude client. The next sprint will add two money-saving changes: cheaper repeats of the long timetable, and a size check before sending. She needs to know which parts of the client her fake must imitate.

Only the regular `client.messages` namespace is involved. In the Claude API TypeScript SDK, prompt caching, which lowers the cost of repeated context after a full-cost first request, is `client.messages.create` with `cache_control`. Token counting, which reports `input_tokens` ahead of a request, is `client.messages.countTokens`.

```typescript
const countResponse = await client.messages.countTokens({
  model: "claude-opus-5-6",
  messages: messages,
  system: system,
});

const response = await client.messages.create({
  model: "claude-opus-5-6",
  max_tokens: 16000,
  cache_control: { type: "ephemeral" },
  system: system,
  messages: messages,
});
```

Her fake therefore needs a `messages` object with two methods, `create` and `countTokens`.